**A first upload that fails or prompts unexpectedly**

Sending a local file to a claude.ai connector for the first time fails when Claude Code is in the `dontAsk` permission mode, and it stops for approval even under `bypassPermissions` or auto mode. Leave `dontAsk` for another mode to approve it. Both results come from the permission prompt that Claude Code's beta file transfers show before the first transfer to each connector, a prompt that Google Drive, Gmail and Microsoft 365 are exempt from.